Restrictive blocks create friction for development and business teams that want to innovate quickly with AI. One Claude Marketplace vendor claims to remove that friction by putting a comprehensive runtime safety net in place, which it presents as the way to adopt AI safely at scale. That claim comes from the listing for Cyera, an AI Security Platform powered by Claude.